# Decision guide: which interactive sign-in for Claude Desktop on Google Cloud's Agent Platform?

Administrators of Claude Desktop on 3P (Claude Desktop with third-party inference) on Google Cloud's Agent Platform, formerly Vertex AI, can settle interactive sign-in with three questions.

**Do users have Google identities?**

- *Yes.* Use in-app Google sign-in. If those accounts federate to another identity provider (IdP), `inferenceVertexOAuthLoginHint`, available since 1.12603.0, fills in Google's account chooser ahead of time and forwards to that IdP. Any `{username}` in the hint becomes the OS login name.
- *No, and you don't want to provision them.* Set `inferenceVertexWorkforceAudience` (since 1.10628.0) to your workforce-pool provider audience. Sign-in then goes to your own IdP, followed by an exchange at GCP STS, Google's token exchange endpoint, and no Google identity is involved.

**With Workforce Identity, which project covers STS billing and quota?** By default it is the Vertex project ID. Name a different GCP project in `inferenceVertexWorkforceUserProject` if you want one.

**With Workforce Identity, where does the IdP sign-in run?** `inferenceVertexWorkforceAuthFlow` (since 1.25927.0) takes one of two values.

| | `browser` (default) | `broker` |
| - | - | - |
| Runs in | The system browser | The OS Microsoft Entra broker: Web Account Manager on Windows, Company Portal on macOS |
| IdP | Your OpenID Connect provider | Microsoft Entra ID only |
| Setup | Register `http://127.0.0.1:<port>/callback`, or `http://127.0.0.1/callback` for Entra | Set `issuer` in `inferenceVertexWorkforceOidc` to `https://login.microsoftonline.com/{tenant-id}/v2.0`, and add the broker's redirect URIs to the Entra app registration |

Pick `broker` when Entra Conditional Access device or token-protection policies have to be met, because the broker can satisfy them. It does not work on Linux, so Linux devices need `browser`, as do organizations on Okta or Ping.